**Q: I'm new to editing `.mcp.json` for Claude Code. Could someone show me what it looks like to keep one HTTP server's tools loaded while everything else stays on demand?**

Add the `alwaysLoad` field to that one server's entry:

```json
{
  "mcpServers": {
    "core-tools": {
      "type": "http",
      "url": "https://mcp.example.com/mcp",
      "alwaysLoad": true
    }
  }
}
```

Here `core-tools` is an HTTP MCP server, and `"alwaysLoad": true` exempts it from tool search, the default Claude Code behavior of deferring MCP tools until Claude looks them up. Its tools load into context regardless of `ENABLE_TOOL_SEARCH`, and your other servers remain deferred. Use the exemption for a few tools needed on every turn, because upfront tools take up conversation context.